**Q: We only set up sales-side positions in the commercial-legal plugin. What happens when a purchasing-side NDA arrives?**

Triage stops until that side is configured. The nda-review skill in Anthropic's claude-for-legal repository tells Claude to read the playbook in the config that matches the company's side, either `### Sales-side playbook` or `### Purchasing-side playbook`, and to note the side in the output so the reviewer knows which playbook was applied. If the matching side is marked `[Not configured]`, Claude is instructed to stop and tell the user to run the cold-start interview, the plugin's setup conversation, for that side:

```
/commercial-legal:cold-start-interview --side <side>
```

The triage of the non-disclosure agreement (NDA) can proceed only after that.